Changing one character in a system prompt costs a Claude API caller the cached messages that follow it, while an edit inside `tools` reaches even further because tools sit ahead of both. In each case the invalidated stretch is rewritten to the cache instead of being read from it. The reason is the design of the Claude prompt cache: it is a byte-exact prefix match that walks the request in the order tools, system prompt, messages.